**Worked example: from a summary to a research question**

A researcher has a multi-page PDF of the Wikipedia article on Earth, saved as `earth.pdf`, and wants Claude on Amazon Bedrock to help study it from a Python script. The first request is a quick overview.

```python
with open("./earth.pdf", "rb") as f:
    file_bytes = f.read()

content = [
    {"document": {"format": "pdf", "name": "earth", "source": {"bytes": file_bytes}}},
    {"text": "Summarize this document in one sentence"},
]
```

The list `content` is the body of the user message, and it has two blocks. The document block carries the file, and its `"format"` value of `"pdf"` identifies the file type. The text block carries the instruction. Claude analyzes the full PDF to produce its answer, even though the request is for a single sentence, and the article's images and complex layout are things it can process.

Next, the researcher wants a specific answer. The document block stays exactly as it was, `"format": "pdf"` included, and only the text block changes:

```python
content = [
    {"document": {"format": "pdf", "name": "earth", "source": {"bytes": file_bytes}}},
    {"text": "What does this document say about the atmosphere?"},
]
```

At this stage the researcher also wants to see which passages support the answer. That need is met by citations, a feature that can be used together with PDF processing and that allows Claude to refer to specific parts of the document when it responds. Research is one of the workflows where PDF processing with citations is particularly useful, along with document analysis and content extraction.